Which hashing algorithm does Anthropic want? Priya, a backend developer at a recipe app, has spent an afternoon on that question. Her system already computes hashes of each user's email address and name, and she wonders whether she must recompute them before registering users with the Claude API.

She can keep her own function. In the `external_user_details` object of the beta Create User Profile endpoint (`POST /v1/user_profiles`), `email_hash` is a hash of the entity's email address and `name_hash` is a hash of the entity's name. The platform computes both. Anthropic treats each as an opaque string and does not prescribe the hash function.

The limit to check is length: each value must be 1 to 255 characters. Both fields are optional, and `external_user_details` is not accepted under the legacy `user-profiles-2026-03-24` and `user-profiles-2026-08-18` beta headers.